**Finding Chat and Cowork work in one place**

A secondary-school history teacher uses Claude in two ways. Some of her lesson preparation happens in Chat, and some happens in Claude Cowork. On a Sunday evening she needs something she made weeks ago and cannot remember which of the two she used.

According to Anthropic's changelog entry of July 7, 2026, she no longer needs to remember. The entry says: "Chat and Cowork now share a home too: your projects and artifacts from both are in one place." Whichever one she worked in, her projects and artifacts appear in that shared place.

The statement was part of the Beta announcement that brought Claude Cowork to web and mobile for Individual accounts. Anthropic said it was rolling the release out over several weeks, starting with the Max plan and adding more plans afterward.